# Field names by SDK language in a Claude Opus 5.6 migration

Several Messages API fields that a move to Claude Opus 5.6 (`claude-opus-5-6`) touches are spelled differently across the Claude SDKs. A search for the API spelling alone can miss them in Ruby, Java, PHP, C#, or Go code.

| API field | Ruby | Java, PHP | C#, Go |
|---|---|---|---|
| `system` | `system_` | `system` | `System` |
| `tools` | `tools` | `tools` | `Tools` |
| `display` | `display_` | `display` | `Display` |
| `output_config.format` | `output_config.format_` | `outputConfig.format` | `OutputConfig.Format` |

**`system` and `tools`.** Migration steps vary with the model you leave, and some of them edit one of these two fields. Apply such an edit to new conversations. Applying it to a conversation in progress might mean dropping the blocks that fail.

**`display`.** This field asks for summaries. Use it if the app shows thinking or the text that appears between tool calls. The step covers code from Claude Opus 5, 4.8, 4.7, 4.6, 4.5, 4.1, Claude Sonnet 5.5, or Claude Sonnet 5. That same code has to handle thinking blocks in each response and budget for their tokens.

**`output_config.format`.** Code from Claude Opus 4.5 or 4.1 uses this field in place of `output_format`. A C# project, for instance, sets `OutputConfig.Format`.

Renaming is only part of the schema work. Structured outputs and strict tools need two more changes when the starting model is Claude Opus 5.5, 5, 4.8, 4.7, 4.6, 4.5, 4.1, Claude Sonnet 5.5, or Claude Sonnet 5. Strip nonstandard keywords such as `nullable` from output schemas and strict tools, and add handling for output that fails the schema.